The Claude Academy tutorial "Claude for nonprofits in action: getting started" ends its setup phase with Claude saving a map to memory. The map is the record of where the organization keeps everything. Claude stores it after two earlier steps are finished: the operations lead has answered a few quick rounds of questions, and she has connected the one tool that Claude couldn't reach.